Boris Cherny's keynote at Code w/ Claude London 2026 suggested that programming got complicated over time. The Head of Claude Code pointed to compilers, typecheckers and build systems, each a layer that pushed the distance between "I have an idea" and "it runs" a little further out. Anthropic's recap of the event said that agents are collapsing that distance again: you describe a problem and the program shows up. It compared this to the calculator feeling of Cherny's TI-83 days, "except the calculator can write a distributed system."